**Worked example: getting a Git LFS repository to open in the Code tab**

Priya uses Claude Desktop on macOS. In the Code tab, which is Claude Code inside the desktop app, she selects a project folder and sees `Failed to load session`.

That message has three likely causes: the selected folder no longer exists, file permissions block access, or the Git repository requires Git LFS and it isn't installed. The first things to try are selecting a different folder or restarting the app. A different folder loads normally, which points her back to the repository.

On her next attempt she sees "Git LFS is required by this repository but is not installed." She installs Git LFS from [git-lfs.com](https://git-lfs.com/) and runs:

```bash
git lfs install
```

The fix ends with a restart of the app. Priya presses Cmd+Q, but Claude doesn't respond, so she opens Force Quit with Cmd+Option+Esc, selects Claude, and clicks Force Quit. On Windows, the equivalent is to open Task Manager with Ctrl+Shift+Esc and end the Claude process. After reopening, her session loads.

A teammate later sees a similar-looking message, "Git is required," which concerns Git itself. Sessions that run in their own worktree depend on Git, so the answer is to install Git (Git for Windows on Windows) and retry. If he were on Windows and not using worktrees, the prompt would suggest an old build: versions of Claude Desktop before 1.49585.0 asked for Git before any local session there, and updating the app is the fix.